**Questions and Answers About the fsi-strip-profile Skill**

*What does the skill produce?*
It creates investment banking strip profiles, meaning company profiles for pitch books, deal materials and client presentations. The output is 1-4 information-dense slides that use quadrant layouts, charts and tables. The skill is part of the investment-banking plugin in Anthropic's GitHub repository anthropics/financial-services.

*Does the user see a plan before any slide is built?*
Yes. Claude is instructed to print an outline to chat first, giving 4-5 bullet points for each item. Those bullets must contain actual numbers, and placeholders are not allowed. Claude also lists the fonts, the hex color codes and the chart type chosen for each data set, and asks whether the outline and visual strategy align with the user's vision.

*Can a profile show some figures in millions and others in billions?*
No. The skill's normalization rules call for $mm or $bn throughout, never a mix of the two. Every amount is also converted to one consistent currency.

*Are paragraphs allowed on the slides?*
They are not, because all body text must be bullets.

*How are the bullets placed?*
All bullets for one part of a slide go into a single textbox. The skill marks one textbox per bullet as wrong because it causes alignment issues. With PptxGenJS, an array is passed to `slide.addText`, and each item has this shape:

```javascript
{ text: 'Employees: 140,000+ globally across 6 continents', options: { bullet: { indent: 10 }, breakLine: true } }
```

The textbox option `paraSpaceAfter: 6` sets the space after each paragraph, measured in points.